**Q: My understanding is that vouch-run, in the Vouch plugin, fires off all pipeline stages in parallel and always fact-checks the output. Have I got that right?**

No, on both points. The Vouch plugin's vouch-run executes a vouch pipeline by running its stages sequentially, one after another. It debits the budget per stage and spawns the vouch-stage subagent to carry out the work. Checking is optional: vouch-run can call vouch-adversary, the component that verifies claims and attaches verdicts to them, on any Claim objects, but that step is not described as mandatory. Vouch is listed in the Claude plugin marketplace.